**Client-level `timeout` in the Anthropic Java SDK**

Calling `timeout(...)` while building the client changes the default time limit for all method calls made with that client in the Anthropic Java SDK. Its argument in this example is a `java.time.Duration` of 30 seconds. Note that a whole-request limit like this one also ends any stream that runs past it.

```java
import com.anthropic.client.AnthropicClient;
import com.anthropic.client.okhttp.AnthropicOkHttpClient;
import java.time.Duration;

AnthropicClient client = AnthropicOkHttpClient.builder()
    .fromEnv()
    .timeout(Duration.ofSeconds(30))
    .build();
```